A bike-repair marketplace has an agent on Claude Managed Agents that drafts repair quotes with Claude Haiku 4.5. The developer never asked it to reason before replying, yet it does, and he hunts for a way to shrink its reasoning allowance to 1,024 tokens.

The behavior comes from Managed Agents. On Claude 4.5 models, it switches on manual thinking by itself. Manual thinking, also called extended thinking, is the mode in which Claude thinks against a token budget before answering. The budget in this case is fixed, and the developer can't change it.

Within Managed Agents, he should set effort on the agent's model instead. Choosing his own `budget_tokens` value is possible only on the Messages API, where it must be at least 1,024 and less than `max_tokens`. That setting is a legacy one, and Claude 4.7 and later models reject it with a 400 error.